**The Marketing department test of the few-shot prompt**

The Claude Cookbook guide "Text to SQL with Claude" (September 23, 2024) tests its few-shot prompt, which includes example question/SQL pairs, with this question: "What are the names and salaries of employees in the Marketing department?" The guide's Python code sets the model to `claude-sonnet-5-5`, and the SQL that Claude generated was:

```sql
SELECT e.name, e.salary
FROM employees e
JOIN departments d ON e.department_id = d.id
WHERE d.name = 'Marketing';
```

The statement joins the two tables of the SQLite test database on the department ID, keeps only Marketing rows, and returns the name and salary columns.